Hannah writes automated tests for a Model Context Protocol (MCP) server at a publishing company. One test covers the message the server sends when it closes a client's notification stream, and she needs to know what to assert. In MCP version 2026-07-28, that payload is `SubscriptionsListenResult`, the result of a `subscriptions/listen` request, sent only when the server ends the subscription gracefully.

Two fields are required. `resultType` is a string that tells the client how to parse the result. `_meta` is a `SubscriptionsListenResultMetaObject`, which carries the identifier of the stream being closed. Apart from these, the result body is empty. A passing example looks like this:

```json
{
  "resultType": "complete",
  "_meta": {
    "io.modelcontextprotocol/subscriptionId": "listen-1"
  }
}
```

Hannah's test fails the server if either field is missing.